**Moving Slack conversations into coding sessions**

Getting context out of a Slack conversation and into a coding session was the aim of a feature Anthropic announced on December 8, 2025. Released in beta as a research preview, it let people hand off tasks from within Slack itself, with the work going to Claude Code. Anthropic's announcement of the feature was titled "Claude Code and Slack."